**Q: A timestamp on line one of my system prompt is tiny. It can't matter for Claude API caching costs, can it?**

Its position is what costs you, regardless of size. Anything that changes per request, such as a timestamp or a queue position, and sits ahead of the stable prefix turns every request into a full cache write, because the prompt cache needs a byte-exact prefix match.

Anthropic tested this with a status line of just 25 tokens. At the front of the system prompt, it made each request write the whole conversation to the cache. Moved to the end of the newest user turn, the same line left the cache read intact. Move your timestamp there.